**`updates.result` in TestDino's manual-run tools**

`updates.result` is the field that holds a case's outcome in a TestDino manual execution run. It accepts a result in display form or in canonical form. The `testdino-manual-runs` skill in the TestDino plugin says that canonical values are safest and gives these as examples:

```text
passed
failed
blocked
skipped
retest
untested
```

Changing a case's result is one of the jobs of the `update_run_test_case` tool.